Homebrewers want ingredient stock checked on shop websites, and the app's developer has a working `handle_browser_action(name, tool_input)` function but nothing that turns a Claude response into results. For the browser use tool (`browser_toolset_20260801`) with `claude-opus-5-6`, this Python pattern fills the gap:

```python
NOT_EXECUTED = "Not executed: an earlier action in this turn failed."


def process_tool_calls(response: Message) -> list[ToolResultBlockParam]:
    tool_results: list[ToolResultBlockParam] = []
    failed = False
    for block in response.content:
        if block.type != "tool_use" or block.toolset_name != "browser":
            continue
        result: ToolResultBlockParam = {
            "type": "tool_result",
            "tool_use_id": block.id,
            "toolset_name": "browser",
        }
        if failed:
            result["content"] = NOT_EXECUTED
            result["is_error"] = True
        else:
            try:
                result["content"] = handle_browser_action(block.name, block.input)
            except Exception as err:
                result["content"] = f"Error: {err}"
                result["is_error"] = True
                failed = True
        tool_results.append(result)
    return tool_results
```

The `failed` flag flips on the first exception, so later calls are skipped yet still answered. The `continue` line assumes that only the browser toolset is declared; calls to other tools must be routed there if the app adds any.